A new hire at a fitness-tracking company is asked to prototype an autonomous coaching agent. He has example code written for the Claude API but no login, and he has heard that part of the company uses Claude through a cloud provider.

What he needs for Claude Managed Agents (beta) depends on the platform. On the Claude API there are two prerequisites: a Claude Console account, which he can create or sign in to at platform.claude.com, and a way to authenticate, such as signing in with the `ant` CLI or using an API key.

If his team uses Claude Platform on AWS or Claude Models on Google Cloud (Anthropic managed), he follows that platform's own setup steps instead. He then checks how requests are made on that platform and adapts the Claude API examples to match.